**Predicting which files a directory sync will collect**

To forecast what a recursive Claude Managed Agents sync will touch, check content, location and name. On content, a top-level `type:` key qualifies a file. On location, sitting immediately inside `agents/`, `environments/`, `memory_stores/`, `vaults/` or `deployments/` is enough. On name, being called or beginning with `agent`, `environment`, `memory_store` or `deployment` qualifies it. Folders qualify by holding a `SKILL.md`. A single match suffices. These rules govern `ant apply` in the Anthropic CLI (2.18.0 or later) whenever its argument is a directory or `.`.